**Default prefix check result on five Claude models**

Claude Fable 5.2, Claude Mythos 5.2, Claude Mythos 5.1, Claude Opus 5.6, and Claude Sonnet 5.6 respond to a failed prefix check with a 400 error when `prefix_mismatch_behavior` is unset. The prefix check fails, for example, when `system`, `tools`, or an earlier message changed after Claude produced a thinking block that the request sends back. This default holds on the Claude API and the cloud platforms that run the check. Message Batches API items are an exception and get no error when the setting is unset.